**Core built-ins load upfront while MCP tools can be deferred**

Bash, Read, Edit and the other core built-in tools of the Claude Agent SDK are placed in context from the start, so the agent has them without a lookup. Tools you register are open to on-demand discovery, whether a remote MCP server supplies them or you provide them through a custom SDK MCP server. That split describes the scope of tool search, the SDK feature that loads tool definitions only when needed.